**What Claude Code does after Talk to Claude is selected**

Talk to Claude opens a voice conversation in a Claude Code session on web or desktop, and Claude Code then keeps that conversation going. It carries out what the user asks and reports back. The claude.com changelog describes the behavior of this beta feature in one line: "Claude Code keeps the conversation going, doing what you ask and reporting back."